Diff length is not the measure of a change when hill-climbing a Claude-powered app on an eval; effect on the score is. Fixing a failure behavior at its root does not require a large patch. The whole fix can be a single missing fact added to the prompt, a new tool, or a different `effort` setting. What matters for a round is whether the change moves the metric by enough for the eval to see it.